**I registered an OAuth app with a client ID and redirect URI. I figure that's all Linked billing needs, right?**

Not yet. Linked billing, the beta Claude API feature that bills requests to a customer's Claude organization, expects three more pieces on the app before you build the link-and-bill flow:

- **Client authentication** for the app.
- **An operator service account**, the identity your back end uses when it sends requests that the customer pays for.
- **A default workspace.**

All three have to be configured; having two of them isn't enough. Once they're in place, set up a test customer (a second Claude organization of yours) and a test user on the app's **Test users** list, then start on the approval flow.